`for await (const messageStreamEvent of stream)` is the loop that consumes a streamed Claude API response in the Anthropic TypeScript SDK. The `stream` value comes from an awaited `client.messages.create()` call that includes `stream: true`, and the response is delivered with Server-Sent Events (SSE). Every event has a `type`. To cancel before the end, either `break` out of the loop or call `stream.controller.abort()`.

```typescript
const client = new Anthropic();

const stream = await client.messages.create({
  max_tokens: 1024,
  messages: [{ role: "user", content: "Hello, Claude" }],
  model: "claude-opus-5-6",
  stream: true
});
for await (const messageStreamEvent of stream) {
  console.log(messageStreamEvent.type);
}
```